Credentials used through `mcpdo` in MCP Inspector v2 do not get a separate storage location. OAuth state and secrets end up where every other Inspector client puts them, because the `mcpdod` daemon that keeps connections open uses the common `oauth.json` and the common secret store. The usual caveat therefore carries over. With no OS keychain available, the fallback to a file happens automatically, and that file (`secrets.json`) stays plaintext unless a key is supplied. Stored OAuth tokens and secrets are unaffected when the daemon crashes.